`chronograph-gp-analyst` is an agent in the Chronograph GP plugin for Claude. The marketplace listing describes it as an end-to-end orchestrator for GP (general partner) portfolio and fund analysis. Among the outputs that it builds are portfolio-company one-pagers, LP (limited partner) quarterly updates, fund quarterly review packs, markup/markdown briefs and TVPI (total value to paid-in capital) attribution.